The Bubble MCP (beta), which lets Claude build apps on the visual app builder Bubble, accepts requests beyond creating screens and logic. Bubble's Claude marketplace listing says users can ask Claude to connect their app to other services, naming Stripe and the user's own API as examples. They can also ask Claude to match a design taken from a Figma file or a screenshot.